# Architecture of the MCP Chatbot in "Claude with Amazon Bedrock"

The Claude Academy course "Claude with Amazon Bedrock" teaches the Model Context Protocol (MCP) through a hands-on project: a chatbot with a command-line interface (CLI) that lets users chat with a set of documents. Its purpose is to show how MCP clients and servers work together and to give the learner practical experience with both sides of the MCP architecture.

## Three components

1. **The MCP client** handles user interaction and the chat interface.
2. **The MCP server** provides tools for document operations.
3. **Document storage** is an in-memory collection of various file types.

## How the components connect

The word "server" has two meanings in this design, and they should be kept apart. The application has its own server, and the MCP client sits inside it. The MCP server is a separate component. Communication between the MCP client and the MCP server runs in both directions, and the MCP server's tools act on the documents.

## The two core tools

The MCP server implements two core tools. One reads the contents of a document, and the other updates the contents of a document. Together they supply the document reading and editing capabilities that the chatbot gives to Claude.

Traced from the user outward, the chain begins at the chat interface that the MCP client handles, continues across the two-way connection to the MCP server, and ends at the in-memory documents that the read and update tools operate on.